After three late nights on a government cleaning contract proposal, the owner of a janitorial company gets a rejection with no score attached. His firm had never qualified to bid.

That outcome is why the grant-rfp-writer skill in Anthropic's Small Business plugin puts the decision to bid ahead of any writing. Its go/no-go reference calls writing a response the organization is disqualified from the most common and most expensive failure in this work. It costs an evening, often several, from someone who has very few, and the rejection arrives without ever being scored.

The reference states its position plainly: "A fast, well-reasoned no is the product." In its view, quick refusals are what make 50 bids a week possible. "The filter is the skill; the writing is the easy part." For the owner, that means screening each solicitation before drafting a page.